**I figured the CMS Coverage connector only gives Claude search results, so I'd still have to go get the policy text myself. Is that right?**

That's mistaken. Alongside its search tools, the CMS Coverage connector has detail retrieval tools that fetch complete policy documents. Examples are `get_ncd`, `get_nca` and `get_cal`.

A retrieved document includes the coverage criteria, indications, limitations, effective dates and documentation requirements. So if you are researching a National Coverage Determination (NCD, an official nationwide Medicare policy), `search_ncds` is the tool for finding it and `get_ncd` is the one for fetching the whole document. These tools cover Medicare Part B only, so Part A inpatient coverage and Part D formularies are out of scope.